**Claude Code features that every subscription plan includes**

Whichever plan a claude.ai account is on, from Pro through Max, Ultra, and Team to Enterprise, three Claude Code features are included: Artifacts, cloud scheduled tasks, and cloud sessions. An Enterprise user who can't start a cloud session should check the seat type first, because only a seat that includes Claude Code qualifies. The HIPAA configuration also matters on Enterprise, since it disables some plan features in organizations where it is applied.